Zoom Video SDK accounts map onto Zoom's standard rate limit tiers according to their plan. The "Rate Limiting Strategy" guide in the Zoom plugin for Claude states that two plans use Pro limits: Pay As You Go, which is marked deprecated, and Annual Prepay Monthly Usage. All other Video SDK plans use Business+ limits, the tier that also applies to Business, Education, Enterprise and Partners accounts.